An account executive's strongest enterprise call is on record, and her company has no formal brand guide. She asks whether the recording will be read in full when brand guidelines are generated or dropped early.

A made-up example in the source-ranking reference of the discover-brand skill, part of Tribe AI's Brand Voice plugin for Claude Cowork, walks through a similar Gong transcript. Under default weights it scores 0.345. With no AUTHORITATIVE (official) documents found, adaptive scoring raises its explicitness from 0.2 to 0.5 and the CONVERSATIONAL trust weight from 0.6 to 0.85:

```
(1.0×0.30 + 0.5×0.25 + 0.4×0.20 + 0.7×0.15 + 0.4×0.10) × 0.85 = 0.552
```

The stated 0.552 is above the 0.5 threshold for deep fetch, the stage where documents are fully retrieved and analyzed. The adjustment exists so that conversational material meaningfully contributes to guideline generation when no formal guidelines exist.